**Refreshing with just `openid` after a broader approval**

Say a person approved `openid`, `email`, `profile`, and `offline_access`, and a background check in the app needs less than that. With signing in with Claude (beta), the refresh may list a subset in its `scope` parameter, never anything unapproved. Nothing is lost for good. A later refresh gets back all approved scopes that remain on for the app simply by omitting `scope`.